**I leave Claude Code running unattended in VS Code in bypass permissions mode. Will it sit waiting for me if it tries a risky delete?**

From version 2.1.309 it won't wait on that prompt. Claude Code 2.1.309 (October 22, 2026) changed the prompt for dangerous `rm` and `rmdir` commands in bypass permissions mode, in both the Desktop app and VS Code. The command is denied at once, and the denial comes with a hint to rewrite it. The stated purpose was to let unattended sessions keep going. The dangerous delete still doesn't run as written, so the change removed the wait without approving the command.